Margins and growth rates for a company tear sheet are worked out in one dedicated pass, not while data is being saved. In the S&P Global plugin's tear-sheet skill, that pass is Step 3b (Calculate Derived Metrics). Files such as `financials.csv` and `segments.csv` therefore carry only what the MCP tools returned, with no derived figures added. The skill, in the anthropics/financial-services repository, labels this instruction "Raw values only."